Five tool names close out the tool list of a legal-data server available to Claude: `get_document_text`, `get_markdown`, `get_document_with_version`, `get_source_url` and `horizon_scan`. They follow ten listing tools, such as `list_jurisdictions` and `list_documents`, on the plugin's Claude marketplace page. The server that provides all of them is the Lawstronaut MCP, a Model Context Protocol server reached through the Lawstronaut plugin.